`display_progress` is the application-defined method that renders the summary in a Python Agent SDK todo tracker. It reports how many tasks have status `completed` out of the total and how many have status `in_progress`. Each task is listed by its `subject`, except that an in-progress task with an `activeForm` label is shown by that label.

```python
completed = len([t for t in self.tasks.values() if t["status"] == "completed"])
in_progress = len([t for t in self.tasks.values() if t["status"] == "in_progress"])

print(f"\nProgress: {completed}/{len(self.tasks)} completed")
print(f"Currently working on: {in_progress} task(s)\n")
```

With no tasks, it prints `Progress: no open tasks`.